Someone has to be accountable for priorities and agree to a single approach for every team when an organization adopts an AI-native software development lifecycle. Anthropic's December 17, 2026 article "The path to an AI-native SDLC" assigns both duties to one person, whom it calls the DRI, or directly responsible individual, for priorities. That person is the executive sponsor for engineering, security and assurance.